A pre-launch attempt to break a Claude product's restrictions is not a one-time task. When the model changes, when the prompt changes, or when a feature changes, the attempt is made again, and the outcomes are kept on record. Anthropic calls this guardrail "test the limit," and it is one of the practices that keep limits working in non-promptable offerings, those with limits enforced by the product.